**Just uploaded a plugin and the Bundle says it isn't available?**

An upload is followed by a content scan, and a plugin added to a Bundle right after upload can be refused with the words "names a Plugin that is not available to the organization". Retrying once the scan has finished is the fix for that case. When the plugin isn't new, the IDs in `error.details.plugin_ids` need comparing with the conditions for adding plugins. In the Claude Tag API, a beta limited to Claude Enterprise organizations, this `400` carries the code `plugin_not_available`.